Create Bundle is the Claude Tag API endpoint that makes a new Bundle, which is a named set of access that Claude can use in a Slack channel or a Slack workspace. The endpoint is in beta, and its method and path are:

```
POST /v1/organizations/claude_tag/bundles
```

A Bundle that this request has just created grants nothing, and it is not attached to anything.